A desktop support technician at an accounting firm has just copied a partner's Claude Office add-in data off a Mac that is about to be reimaged, using `export-addin-data.sh` from the claude-for-msft-365-install plugin. Before the machine is wiped, she wants proof that the copy holds everything.

On macOS the add-in's stores are SQLite databases, so the check is a direct comparison. She runs the same query twice, once against the `IndexedDB.sqlite3` file in the export and once against the original file in Office's storage:

```bash
sqlite3 <path>/IndexedDB.sqlite3 'SELECT sum(length(value)) FROM Records;'
```

The query adds up the length of every value in the `Records` table. If the total from the copy matches the total from the original, the copy is whole. This check is for macOS, where the stores are SQLite.